The Tone-by-Context Matrix is a table in the guidelines produced by the guideline-generation skill of Tribe AI's Brand Voice plugin for Claude Cowork. It rates each context on formality, energy and technical depth and adds an example phrase. In the skill's illustrative rows, cold outreach has medium formality, high energy and low technical depth. An enterprise proposal has high formality, medium energy and high technical depth, and social media has low formality, high energy and low technical depth.